**Asked in a team channel:** Anyone have copy-paste wording that stops Claude Sonnet 5 from quietly sitting on minor or uncertain review findings?

**Answer:** Anthropic recommends this language for code review with Claude Sonnet 5:

```text
Report every issue you find, including ones you are uncertain about or consider low-severity. Do not filter for importance or confidence at this stage - a separate verification step will do that. Your goal here is coverage: it is better to surface a finding that later gets filtered out than to silently drop a real bug. For each finding, include your confidence level and an estimated severity so a downstream filter can rank them.
```

It makes coverage the goal and asks for a confidence level and severity estimate on each finding. You can use it without an actual second step, though moving confidence filtering out of the finding step often helps.